**"Accuracy is critical" and the urge to add voters**

A tutoring product on Claude Managed Agents (beta) must get its math right, so having three agents solve each problem and vote looks attractive. So does calling a model again from application code to verify the result or request a new one. Both designs multiply what each answer costs, across all traffic. For agents that solve problems singly, including support and document Q&A agents, the recommended design has one agent produce the answer, with no checker roster and no client-side second pass. A checker that is deliberately chosen can still be built, with its per-answer cost stated.